Tomás has just set up a new laptop and installed Claude Code, but he has not used it yet. A teammate sends him a URL beginning with `claude-cli://`, meant to start a session in their project, and asks him to click it during onboarding.

One step has to come first. These URLs are Claude Code deep links, and they depend on a handler: the registration that tells the operating system to pass `claude-cli://` URLs to Claude Code. To make links open on a machine, the user first sends a prompt in an interactive Claude Code session on that same machine, so that Claude Code registers the handler. Tomás runs `claude` in a terminal, types a prompt and sends it. After that, he clicks his teammate's link.